A visual inspection startup keeps a set of its own machines for the research staff only. A developer is asked to point the research Slack channel's Claude sessions at those machines, and writes an API call that is refused.

Those machines form a restricted pool: a self-hosted runner pool that only some members may use. The Claude Tag API, which is in beta and limited to Claude Enterprise organizations, can't put a channel or workspace on one. Sending the pool's `ccpool_` ID as `environment_id` returns `400` with `runner_pool_restricted`, or with `slack_channel_set_up_settings_refused` if the request also set the channel up.

The move is an organization owner's job in claude.ai, whether onto the pool or off it. Claude Tag settings are at **Organization settings > Claude Tag**, where a channel's page calls this setting **Environment**. Afterward, an API read of the channel returns the pool's ID like any other.